**Denying waiting members and ending future requests in one call**

Suppose several members of a Claude Enterprise organization are waiting on a connector from the connector directory, and an administrator wants both to turn them down and to prevent anyone from asking again. One Claude API call does both. It denies all the waiting members just as Deny Connector Request would, and it removes members' ability to ask for the connector. It does not depend on the Connector Request having any particular `status`. That call is Set Connector Request Block, an endpoint of the Connectors API, which is in beta.